A teacher who codes on weekends, Tomás has built a quiz generator on Claude for his history classes. The questions he gets are not in the form or at the level he had in mind, and he keeps changing words at random in the hope that something clicks.

What Tomás needs is prompt engineering, the set of best practices for writing and improving prompts. Its purpose covers both of his complaints: helping Claude understand exactly what is being asked, and helping it understand how the person wants it to respond. Instead of random edits, he can revise his prompt with established techniques such as multishot prompting and structuring with XML tags. Prompt engineering is the craft of writing the prompt and does not score the result. To learn whether a revision is actually effective, Tomás uses prompt evaluation, which is automated testing with objective metrics.